**Worked example: one customer, two profiles**

A developer runs an app that uses Claude Platform OAuth linked billing (beta). A customer writes in: "The approval page told me to contact you with the code `user_profile_already_linked`."

That message is expected. When an organization is already connected through another of the app's profiles, `auth.claude.com` asks the person to contact the app's developer with this error code. The developer's log of the redirect agrees, showing an `error_description` that starts `This organization already has an active connection`.

The cause lies in how connections work. A connection is the record tying a customer's Claude organization to one user profile of the app. An organization gets one connection per app at a time, and a profile gets one connection at a time. This approval asked for a second connection for the same organization.

Nothing in the error names the profile holding the connection, so the developer opens platform.claude.com/customers/user-profiles and searches the customer's profiles. Two exist: the new one that was refused, and an older one showing **Linked**. Anthropic doesn't display which organization the older profile is linked to, so the developer asks the customer, who confirms that the linked organization is theirs.

Two fixes are available. The developer can bill the customer through the older profile. Alternatively, the developer can unlink it and send the customer to approve again using the refused profile. Here the older profile serves well, so billing goes through it.

Had none of the customer's profiles shown **Linked**, the person might have selected an organization belonging to a different customer. The response then would be another approval, with a request to check which organization they select.